An inspector looking at an estimate for a part that arrived only as a STEP file finds every tolerance blank. He asks why Claude did not take them from the model or use typical values.

In the rfq-to-quote skill of the Claude for Manufacturing plugin, Path C1 covers a STEP or other 3D file with no drawing, and a STEP file carries no tolerances that this path reads. Each feature's `tolerance` is null, with:

```
reading_basis: unreadable_flagged
```

The gap goes on the estimate's `unreadables` list in these words: *"no tolerance in the STEP file; ask the customer for the drawing or a tolerance spec."* That question returns to the customer through intake. Tolerances are never taken from the model's nominal geometry or from what is typical.